# Lab exercise: simulating the Claude prompt cache lookback in plain Python

This toy program imitates how Claude prompt caching matches prefixes. It makes no API call and ignores cache lifetimes and minimum prompt lengths. A breakpoint is a block marked with `cache_control`, and each list item stands for one block position.

```python
cache = set()

def request(blocks, breakpoints):
    hit = 0
    for bp in sorted(breakpoints, reverse=True):
        for pos in range(bp, max(bp - 20, 0), -1):
            if tuple(blocks[:pos]) in cache:
                hit = pos
                break
        if hit:
            break
    for bp in breakpoints:
        cache.add(tuple(blocks[:bp]))
    return hit

convo = [f"block {n}" for n in range(1, 36)]
print(request(convo[:10], [10]))  # 0
print(request(convo[:15], [15]))  # 10
print(request(convo[:35], [35]))  # 0
```

**Writes.** The last loop stores one item for each breakpoint and nothing for earlier positions. The tuple plays the role of the cumulative hash of everything through the marked block, so a change at or before that block produces a different key.

**Reads.** The inner loop tests the breakpoint's own position, then retreats one block per step, for 20 positions at most, breakpoint included. An empty window ends the search unless another explicit breakpoint exists, in which case checking resumes there.

**Results.** The 10-block turn meets an empty cache and writes at block 10. The 15-block turn sees nothing at 15, reaches the entry at 10, leaves only blocks 11 through 15 to be processed fresh, and writes at 15. The 35-block turn examines blocks 35 down to 16 and misses, since block 15 lies one position beyond the window. A lone breakpoint on the final block keeps hitting only while every turn appends fewer than 20 blocks.